A bioinformatician at a sequencing core has two jobs this week. One collaborator handed her raw files stored on the lab's own machine, and another wants a published dataset from a public archive processed again. She would like one way to start standard processing for both.

The Bio Research plugin for Claude can launch nf-core bioinformatics pipelines, and it does so on either local data or public GEO/SRA data. The pipelines cover three kinds of analysis: RNA-seq, variant calling and ATAC-seq. The first collaborator's files count as local data, and the second request fits if the dataset is held in GEO or SRA. In both cases she picks whichever of the three pipeline types matches the experiment. Launching nf-core pipelines is part of the deep analysis workflows that Bio Research includes.